**Q: I'm designing a spreadsheet to catalog our Claude Enterprise plugins by what's inside them. How many columns do I need, and can one plugin tick several?**

Plan for six columns: skill, command, agent, hook, MCP server and CLI. A plugin is a package that extends Claude for your organization's members, and it can hold any combination of those component types, so a single row may tick several boxes. A sales plugin, for instance, might pair a research skill with an MCP server that connects to a CRM. The Plugins API reports the contents in the plugin's `components` array:

```json
"components": [
  {
    "type": "skill",
    "name": "account-research",
    "description": "Researches a customer account before a call."
  },
  { "type": "mcp_server", "name": "crm", "description": null }
]
```